# Field guide: the JSON of a remote session transcript

A call to `GET /v1/compliance/apps/sessions/remote/{session_id}/messages`, part of the Compliance API for Claude Enterprise organizations, answers with `session`, `data` and `next_page`.

## The `session` envelope

This object describes the session as a whole. Its fields are `id`, `organization_uuid`, `user`, `agent_id`, `started_by_user`, `status`, `created_at`, `updated_at`, `product_surface`, `claude_project_id`, `scheduled_task_id` and `tags`.

| Field | How to treat it on this endpoint |
| --- | --- |
| `user.email_address` | Always `null`; read it from the remote session list |
| `started_by_user` | Always `null`; read it from the list |
| `claude_project_id` | Always `null`; read it from the list |
| `scheduled_task_id` | Matches the list's value |

## An entry in `data`

```json
{
  "id": "csev_01BcDeFgHjKmNpQrStUvWxY4",
  "role": "assistant",
  "created_at": "2026-07-01T17:04:06Z",
  "content": [
    {
      "type": "text",
      "text": "I'll start by reading the spreadsheet...",
      "truncated": false
    }
  ],
  "sent_by_user_id": null,
  "content_unavailable": false
}
```

`role` is either `user` or `assistant`, and `content` holds blocks of type `text`, `tool_use` or `tool_result`. When the API cannot return a message's content at all, as with content beyond size bounds, `content_unavailable` becomes `true`.

`sent_by_user_id` is filled in under narrow conditions: the session is agent-owned, the message is a user message, and a sender can be attributed. In every other case it is `null`, which is why the assistant message above has no value there.

`data` is one page of the transcript. Further pages exist until `next_page` is `null`.